**This Python line decides whether a fresh Access Transparency checkpoint is accepted. See any bug?**

```python
ok = all(signature_valid(k) for k in required_keys)
```

There is one: `all()` returns `True` for an empty list. For the Access Transparency transparency log (beta), a newly fetched checkpoint must be rejected when no key is required, which can happen if your verifier supports none of the signing algorithms. Guard against it:

```python
ok = bool(required_keys) and all(signature_valid(k) for k in required_keys)
```

Also confirm that your `signature_valid` helper returns `False` in both of the other signature failures: a required key has no signature line on the checkpoint, or the line exists and its signature does not verify.